Splitting an MCP App's UI metadata between two places causes Claude to ignore part of it. If, say, `permissions` sits on the `resources/list` entry while `csp` sits on the content item from `resources/read`, the `resources/list` values are ignored, because `_meta.ui` is set on the content item. The remedy is to keep `csp`, `domain`, and `permissions` in one `_meta.ui` object on the content item.